**Q: I came across something called Bright Data in the Claude marketplace. What does it actually add?**

Bright Data is a plugin that integrates Bright Data's web infrastructure into Claude Code. Its marketplace listing describes four kinds of work. The agent can scrape webpages as clean markdown, search Google and get structured JSON results, and extract structured data from 40+ major websites such as Amazon, LinkedIn and YouTube. It also gets access to 60+ MCP (Model Context Protocol) tools for advanced browser automation and data collection. These abilities come packaged as skills, which include a guided scraper builder, and the listing suggests invoking them with ordinary prompts such as "Scrape https://example.com as markdown".